Adding `expo-observe` to an Expo project brings up several identifiers: `markInteractive`, `ObserveInteractiveMarker`, and a higher-order component (HOC) listed as `AppMetricsRoot`/`ObserveRoot`. These relate to EAS Observe, which the Claude marketplace listing marks as paid. The Expo plugin for Claude addresses them, along with anything else about EAS Observe, in the skill called `eas-observe`.